**One collector credential for every kind of Claude Code session**

Rafael supports a retail company's developers. Some run Claude Code in the terminal on the connection from the Enterprise Admin Console, while others use cloud accounts that they set up themselves. The OpenTelemetry collector requires a token, and it refuses data from the second group, whose sessions have no token to reuse.

An **OTLP headers helper script** covers both groups. Rafael sets it in the Enterprise Admin Console and installs the script on each computer. Its headers go with the telemetry data from every session, including those that don't use the organization's connection.

If the script's headers include `Authorization`, that header replaces the token that **Reuse the inference credential** would otherwise send, so the collector must accept the script's value. The script runs only on a computer that accepts the organization's commands.